**What goes in my Kubernetes manifest so a GKE deployment can act as our Google service account when authenticating to the Claude API?**

Add the `iam.gke.io/gcp-service-account` annotation to the Kubernetes `ServiceAccount` object, with the Google service account's address as its value. GKE Workload Identity must also be enabled on the cluster.

```yaml
apiVersion: v1
kind: ServiceAccount
metadata:
  name: inference-worker
  namespace: prod
  annotations:
    iam.gke.io/gcp-service-account: inference-worker@my-project.iam.gserviceaccount.com
```

The annotation binds the Kubernetes service account to the Google one. With that binding in place, the GKE metadata server returns a Google-signed identity token, which the workload exchanges through Workload Identity Federation for a short-lived Claude API access token.